**Q: I assumed `onWindowMsgNotification` belongs only to the video container listener in the Zoom Windows Meeting SDK, so my share render listener needs just the two sharing callbacks. True?**

That's mistaken: `ICustomizedShareRenderEvent` has an `onWindowMsgNotification` as well. The Virtual Method Implementation Guide in the partner-built Zoom plugin for Claude lists 3 required methods for it in SDK v6.7.2.26830:

```cpp
class ShareRenderEventListener : public ICustomizedShareRenderEvent {
public:
    void onSharingContentStartReceiving() override;
    void onSharingSourceNotification(unsigned int nShareSourceID) override;
    void onWindowMsgNotification(UINT uMsg, WPARAM wParam, LPARAM lParam) override;
};
```

`onSharingContentStartReceiving()` means the app has started receiving shared content. `onSharingSourceNotification` fires when the share source changes or sharing is closed. `onWindowMsgNotification` delivers window messages from the share render's child HWND (window handle). The interface is declared in `SDK/x64/h/customized_ui/customized_share_render.h`.